A Python study aid for electrician apprentices should print answers as they are generated, switch to a backup model on a refusal, and stay with that backup for the session. Client-side fallback, a beta feature of the Claude SDKs, covers this with one `with` statement that opens both the conversation's state object and the stream:

```python
from anthropic import Anthropic, BetaFallbackState, BetaRefusalFallbackMiddleware

client = Anthropic(
    middleware=[BetaRefusalFallbackMiddleware([{"model": "claude-opus-4-8"}])],
)
state = BetaFallbackState()

with (
    state,
    client.beta.messages.stream(
        model="claude-opus-5-5",
        max_tokens=1024,
        messages=[{"role": "user", "content": "Why is a ground wire needed?"}],
    ) as stream,
):
    for text in stream.text_stream:
        print(text, end="", flush=True)
    response = stream.get_final_message()
print("\nServed by", response.model)
```

`BetaFallbackState` records which model took over. `stream.text_stream` yields the text, and `stream.get_final_message()` returns the complete response. Not every refusal is retried in a stream, so the study aid also checks the stop reason before treating the answer as finished.